**Signed in with another tool, but the subscription still pays**

A machine-learning researcher on Claude Max runs `ant auth login` for his lab's account and expects Claude Code to start using it. It keeps using his subscription.

Claude Code ranks Anthropic profile and federation credentials, the kind used by the `ant` CLI and Workload Identity Federation, above the subscription OAuth credentials from `/login`, which are the default for Claude Pro, Max, Ultra, Team, and Enterprise users. A profile written by `ant auth login` is a special case: it holds that higher rank only when named in `ANTHROPIC_PROFILE`, and otherwise it ranks below `/login`. He names the profile before starting Claude Code:

```bash
export ANTHROPIC_PROFILE=default
```

`/status` then shows a `Profile` row. A Console API key saved by `/login` would still outrank the profile, and profiles aren't read in bare mode, Claude Desktop, or cloud sessions.